**Q: Several people at my company have asked for the same connector in Claude. Is there an API call that shows me who they are?**

Yes. The Claude API's List Connector Request Requesters endpoint does this: `GET /v1/organizations/connector_requests/{directory_connector_id}/requesters`. You give it the ID of one connector from the connector directory, and it returns the members who asked for that connector, with one entry per request and the newest requests first.

Check your organization type before you build on it. The endpoint is part of the Connectors API, which is in beta and open to Claude Enterprise organizations only. Claude Platform (Claude Console) organizations can't use it, and neither can organizations with HIPAA readiness enabled. Each call also needs the header `anthropic-beta: ce-connectors-2026-09-16`.